**`pathToClaudeCodeExecutable` and `cli_path` change the tool defaults**

`pathToClaudeCodeExecutable` (TypeScript) and `cli_path` (Python) point the Claude Agent SDK at your own Claude Code install. When you use either one, the session gets whichever tools that install provides, under its own defaults. Otherwise the SDK applies task-tracking defaults through the Claude Code binary it bundles. In Claude Code v2.1.268 and later, tools such as `TaskCreate` and `TaskUpdate` come by default only on Claude Opus 4.7, Claude Sonnet 4.6, Claude Haiku 4.5 and earlier models. On other models, no `tool_use` blocks for them appear unless you opt the session in.